A market research bot combines a server tool with its own slow survey analysis tool. Claude ends its turn while the analysis runs. When the developer later sends the finished analysis on the message thread, the Claude Messages API returns a 404.

With async tools, a result delivered after the call's first one is a late result, and two thread setups should be expected to reject it with `thread_not_found`. The first is the bot's case: the thread's `tools` includes a server tool, and the late result follows a response that ended the turn. The second is a thread that starts at a `compaction` block.

The bot recovers by replaying the conversation from its own copy in a new create request that includes the analysis. If most of its late results would fail because calls outlive the short-lived thread, it should send the conversation without `thread`.